Sorting project analytics by a metric puts the largest values first without any extra setting, which suits a top-N ranking, while the plain sort column runs ascending. To see the smallest values first, the direction has to be stated. It affects whichever field `order_by` names, or the default field if none is named; stating it alone fails with 400 on grouped requests or ones filtered on `rbac_group_id` or `user_id`. On the beta Claude API endpoint Get Project Usage (Claude Enterprise, `read:analytics`), that setting is `order`, either `asc` or `desc`.

```
GET /v1/organizations/analytics/projects?starting_date=2026-03-01&order_by=attributed_list_price&order=asc
```